**Getting a weekly status draft without compiling it by hand**

A team that wants its weekly status assembled on a schedule, with the draft appearing in its own channel, can hand the gathering to Claude. The feature for this is a routine in Claude Tag, meaning a scheduled piece of standing work. It depends on Claude Tag being present in the team's channel and on the tracker being connected. Once both conditions hold, Claude collects the week's material at the scheduled time and posts it there as a draft digest.